**Worked Example: One Question Through an MCP Client**

The Claude Academy course "Introduction to Model Context Protocol" includes a Python command-line (CLI) application that joins Claude to a Model Context Protocol (MCP) server. Between the application code and the server stands the MCP client, the piece that lets the application reach the server's functionality. Once the client's functions are implemented, the whole chain of client, server and Claude can be exercised by starting the main application:

```
uv run main.py
```

Then ask:

```
What is the contents of the report.pdf document?
```

Five things happen before an answer appears:

1. The application asks the MCP client for the available tools.
2. It sends those tools to Claude together with the question about `report.pdf`.
3. Claude decides to use the `read_doc_contents` tool.
4. The application has the MCP client execute `read_doc_contents` on the server.
5. The tool's result is returned to Claude, which then responds to the user.

The client is involved at exactly two points in this trace. In step 1 it retrieves the list of tools that Claude will be offered, and in step 4 it carries out the tool call that Claude requested. Choosing the tool belongs to Claude, while executing it is done by the application through its client. The same sequence applies to other questions answered with MCP tools, with a different tool name in steps 3 and 4.